**What brings up the receiver in a Zoom Rivet app**

Bootstrapping the receiver/server in Zoom's Rivet samples is the job of `client.start()`. The client on which it is called is a module client that was instantiated with both auth and receiver options, and its handlers are registered either before startup or close to it. This ordering is a lifecycle pattern that the Rivet SDK skill, part of the partner-built Zoom plugin for Claude, confirmed when it validated the sample repositories.